Marisol runs a six-person commercial cleaning company and has forty prospects but time for only five calls a day. She needs to know whom to phone first.

The lead-finder skill in Anthropic's Small Business plugin, published in the anthropics/knowledge-work-plugins GitHub repository, orders prospects with one score:

```
score = (fit x 0.4) + (signal x 0.4) + (reachability x 0.2)
```

Each of the three components runs from 0 to 10. Fit is how closely a company matches her customer profile. Signal is evidence that something is happening at the company right now. Reachability is how directly she can get to the decision-maker. A prospect with fit 8, signal 10 and reachability 6 scores 3.2 + 4.0 + 1.2 = 8.4.

The score decides the order in which Marisol works the list, and the skill treats that order as the main thing the list is for.